**Does Claude read our entire design system each time someone asks for a deck? And how does it choose when our company has several?**

It reads selectively. For each request, Claude starts with the design system's overview and then reads only the parts that the task needs. The choice among several depends on whether your organization has set a default. With a default design system in place, Claude uses it without asking. When the organization has design systems but none is the default, Claude asks which one to use. A design system is your brand's colors, type and components in reusable form, and the feature is in beta on Pro, Max, Ultra, Team and Enterprise plans.